**The standard add-connector flow for MCP tunnels**

The standard add-connector flow in Claude Enterprise splits the work between two people. The engineer supplies the connector URL, the authentication settings to pick, and an OAuth client ID if there is one. An Owner (Owner or Primary Owner) then works in claude.ai:

1. Open **Organization settings > Connectors** and click **Add** or **Add connector**.
2. Pick the custom connector option, and choose **Web** if a type is requested.
3. Enter the URL, check or enter the name, and choose the authentication settings.
4. Keep **Tunnel OAuth configuration** off, then click **Add**.